**Onboarding letter: the set that our refund tool checks**

Welcome to the team. Before you edit the refund agent, learn one piece of its Python code. The agent runs on the Claude API with async tools, meaning that Claude asks for an approval and the answer can show up much later in the conversation.

```python
# Your approval system fills this store. Nothing in the conversation can write to it.
approved_refunds: set[str] = set()


def issue_refund(refund_id: str) -> dict[str, str]:
    if refund_id not in approved_refunds:
        return {
            "status": "failed",
            "content": f"Refund {refund_id} has no approval on record. Nothing was paid.",
        }
    # Payment code goes here.
    return {"status": "completed", "content": f"Refund {refund_id} is paid."}
```

When Claude calls the `issue_refund` tool, this function runs, and our loop copies the returned `status` and `content` into that call's `tool_result` block.

The membership test protects against two separate failures. In one, Claude calls the tool early, while the approval is still pending. In the other, Claude acts on a forgery: a customer writes an email that reads like the approval, a different tool returns it, and Claude accepts it. Without a check, that email would get the refund paid. With the check, both cases end in `"failed"`, because the ID is absent from the set.

All of this depends on who writes to `approved_refunds`. The approver or the checking system does, and nobody else. Please reject any change that adds an ID because Claude passed an argument saying that the refund was approved, or because a tool relayed text saying so. The call stays refused until our own records show that the approval passed.